`identityTokenProvider` is the TypeScript spelling of the Anthropic SDK option that supplies the identity token, such as a Microsoft Entra token from Azure, for Workload Identity Federation with the Claude API. The other SDKs name it differently:

- Python: `identity_token_provider`
- PHP: `identityProvider`
- C#: `IdentityTokenProvider`
- Go: `option.WithFederationTokenProvider()`
- Java: `IdentityTokenConfig`
- Rust: `.identity_token()`

Once the option is set, the SDK manages the token exchange and refresh loop.